An app for community theater stage managers produces two things: a rehearsal call sheet in Word and a props budget in Excel. The developer wants to state in code exactly which document abilities Claude has on a given call, and wonders whether setting this once at startup is enough.

On the Claude Messages API this is the job of the `skills` list inside the `container` parameter. The list selects which Agent Skills (packaged instructions and files for a task) are available inside the execution container. An entry for an Anthropic pre-built skill has the shape `{"type": "anthropic", "skill_id": "<id>", "version": "latest"}`. In Python:

```python
container = {"skills": [
    {"type": "anthropic", "skill_id": "docx", "version": "latest"},
    {"type": "anthropic", "skill_id": "xlsx", "version": "latest"},
]}
```

Setting it once is not enough. The parameter is required on each request, so the app passes it to every `client.messages.create(...)` call, together with the code execution tool.